**In the On-Call Kit's fictional INC-2001 thread, the CI breakage came from running out of runners, right?**

No. Runner capacity was only the first guess in that test fixture from Anthropic's `oncall-kit` repository, and it was dropped because the `runner.available` metric stayed flat. The invented incident is a silent failure: Jordan Lee deliberately deleted a test in a pull request, CI passed anyway, and no alert fired that Jordan could see. Tests were being skipped without any signal. Priya Shah traced the cause to a skip-filter config that over-matched after a lint rule change, which showed up as a drop in the executed-test count. Reverting the filter change brought that count back. The file, `INC-2001.md`, is labelled "FICTIONAL — test fixture".